The writing-hookify-rules skill, from the hookify plugin in anthropics/claude-plugins-official, contrasts good and bad names for rule files kept in `.claude/`. It approves these four:

- `hookify.dangerous-rm.local.md`
- `hookify.console-log.local.md`
- `hookify.require-tests.local.md`
- `hookify.sensitive-files.local.md`

It rejects three others. `hookify.rule1.local.md` is not descriptive, `hookify.md` is missing `.local`, and `danger.local.md` is missing the hookify prefix.